**The grants are done. How does Anthropic learn about the key?**

Once the key service for Enterprise Frontier Safeguards (EFS, beta) has access to a platform's Cloud KMS key, the key still has to be registered with Anthropic. Four values describe it: the key's project ID, its location, its key ring and its name. They combine into one path, which is paired with the provider type for Google Cloud:

```python
provider_config = {
    "type": "gcp",
    "key_name": "projects/KEY_PROJECT_ID/locations/LOCATION/keyRings/KEY_RING/cryptoKeys/KEY",
}
external_key = client.organization.external_keys.create(
    display_name="efs-google-cloud-us",
    provider_config=provider_config,
)
```

This Python SDK method responds with an `ekey_` ID. Keep it, because the data controls API refers to the key by that ID.